A consultant picks a permission mode in Claude Code, sends the task to the background, and later finds that the agent has fallen back to the default mode. She also sees blank, idle background sessions piling up from the times she pressed `←`.

Claude Code 2.1.141, dated May 13, 2026, addressed both annoyances. Background agents launched via `/bg` or `←←` began preserving the current permission mode instead of reverting to default. On that version or later, she sets the mode first and then backgrounds the work, and the mode carries over. For the clutter, the same release had the daemon automatically retire empty idle background sessions left over from `←` after 5 minutes. The cleanup covered sessions that were both empty and idle.